Deciding when a Claude Code rule should fire comes down to picking one of five moments. A shell command run through the Bash tool calls for `bash`. A change made with Edit, Write or MultiEdit calls for `file`. A completion check, run when the agent wants to stop, uses `stop`. A prompt submitted by the user is caught by `prompt`, and `all` covers every event. These five values are the event types of hookify, the rule-creation plugin in Anthropic's claude-plugins-official repository, and they go in a rule file's `event` frontmatter field, for example `event: bash`.